For a podcast network's episode-prep helper, Priya has written four separate wrappers: one that executes shell commands, one that opens and saves show notes, one that pulls web pages about guests, and one that talks to an outside scheduling service. Keeping them working takes more of her time than the helper itself.

Claude Managed Agents, Anthropic's pre-built agent harness that is currently in beta, supplies built-in tools that match all four jobs. Bash runs shell commands in the sandbox where a session works. File operations handle the files in that sandbox. Web search and fetch search the web and retrieve content from URLs. MCP servers connect Claude to external tool providers. Priya lists the tools and MCP servers when she defines the agent, alongside its model and system prompt, and Claude runs them autonomously during a session.